Developers who call the low-level HTTP methods on the Anthropic client (`client.get`, `client.post` and the rest) and name an HTTP response class in `cast_to` deal with a different package in `anthropic` Python SDK 1.x. Under 0.x the argument read `cast_to=httpx.Response`. Since 1.x runs on the maintained fork `httpx2`, the class at that boundary is the fork's, with the same attributes as before, and it is written `cast_to=httpx2.Response`.